If you build a create request for a Claude API user profile by copying an earlier response, remove the parts that Anthropic fills in before sending it. A sample new profile shows the value `"unrestricted"` and an empty list `[]`, which sit in fields reporting the restrictions or bans Anthropic has open on that end customer's profile. Those fields are `enforcement_status` and `enforcement_actions`, and together with `programs` they make up the three fields to leave out of `POST /v1/user_profiles`.